`platform.claude.com` is where the trace of a Claude Managed Agents session (beta `managed-agents-2026-04-01`) can be viewed. The path ends in the session ID that `POST /v1/sessions` returned. Its `default` segment stands for the Default workspace, and it is replaced with the workspace ID when the API key is not in that workspace.

```text
https://platform.claude.com/workspaces/default/agents/sessions/sesn_abc123
```